**A teammate insists that anything involving the prompt cache is invisible to Claude's input token rate limit, including the first request that fills the cache. Is she right?**

Only partly. The Claude API's default input tokens per minute (ITPM) limit counts uncached input, and writing to the cache is part of that:

- `cache_creation_input_tokens`, the tokens being written to the cache, count toward ITPM.
- `input_tokens`, the tokens after the last cache breakpoint, count toward ITPM.
- `cache_read_input_tokens`, the tokens read from the cache, do not count.

The request that first stores a long prompt therefore uses ITPM for those tokens, while later requests that read it back do not. Because cache reads are excluded, the ITPM limits are effectively higher than the numbers first suggest.